`anthropic_beta_memory_store`, the Anthropic Terraform provider's resource for a named container of agent memories, supports import. An existing memory store is brought into Terraform by its memory store ID using the `terraform import` command. In the example below, the first argument is the resource address and the placeholder stands for the ID.

```shell
terraform import anthropic_beta_memory_store.example_beta_memory_store '<memory_store_id>'
```